An operations manager at a touring theatre company has just hired a stage technician who needs a way to pay for supplies on the road. The same week, a venue asks for a simple way to pay a deposit online. He wonders if Claude can help with either through the company's Airwallex account.

Among the tools on the Airwallex plugin's Claude marketplace listing are three for cards and one for payment links:

```
create_cardholder
create_card
activate_card
create_payment_link
```

The names separate the person who holds a card (`create_cardholder`) from the card itself (`create_card`) and from turning it on (`activate_card`). For the venue's deposit, `create_payment_link` is the listed tool whose name fits. Airwallex describes the plugin as handling account actions in plain language.